No beta header is needed to list plugin marketplaces through the Claude API. A Claude Enterprise organization may include `anthropic-beta: ce-plugins-2026-09-01` on `GET /v1/organizations/plugin_marketplaces`, and the endpoint accepts it, but the header is optional. Dropping it has one consequence: the request then has to state an API version. A List Plugin Marketplaces call without the beta header does so through the `anthropic-version` header, for example `anthropic-version: 2026-10-21`. The Plugins API is unavailable to Claude Platform (Claude Console) organizations and to organizations that have enabled HIPAA readiness.